The Delete Service Account Workspace Member response in the Claude API contains two tagged IDs, meaning identifiers that begin with a prefix showing their kind. `service_account_id` has the form `svac_...` and identifies the service account. `workspace_id` has the form `wrkspc_...` and identifies the workspace. Both values are the ones named in the request to `DELETE /v1/organizations/workspaces/{workspace_id}/service_accounts/{service_account_id}`, which is a beta organization endpoint.